"Call it `test-bucket` for now and rename it after launch," says a developer at a company that writes listing descriptions for car dealerships. The bucket will store the dealerships' retained Claude prompts and responses.

That plan fails for Enterprise Frontier Safeguards (EFS), in beta (Preview) on Claude models on Google Cloud (Google managed). An EFS Cloud Storage bucket needs a globally unique name, and neither the name nor the location can be changed afterward, so the team should settle both before creating it.

One more task comes first. Each project that will hold a bucket or an encryption key needs three services turned on:

```bash
gcloud services enable \
  storage.googleapis.com cloudkms.googleapis.com iam.googleapis.com \
  --project=BUCKET_PROJECT_ID
```

If the key lives in a different project from the buckets, run the command for that project as well.